**We're a marketing team with HubSpot linked in Slack. Is that all Claude Tag needs to cover our workflows?**

Not for every one of them, because the connections (tools an admin links for a channel) vary by recipe. For marketing teams, Claude Tag, which is Claude in Slack, answers policy questions from team docs, drafts from campaign threads, checks lead state, and posts a weekly metrics digest. Across those recipes it draws on HubSpot or Salesforce, plus Google Drive, Notion or Confluence. The weekly metrics digest calls for BigQuery or Snowflake. Your HubSpot link covers the first group, so ask an admin to add a docs tool or a warehouse depending on which recipes you want.